Handover notes for a language-learning app need a short entry on the interface it uses to get replies from Claude, covering which models work with it and how its data handling is classified. The developer writing the notes wants the entry to be accurate for whoever inherits the code.

The app calls the Claude Messages API at `/v1/messages`, which is available on every model. That availability holds on the Claude API, Amazon Bedrock, Amazon Bedrock (bedrock-runtime), Claude Platform on AWS, Claude Models on Google Cloud (both Anthropic managed and Google managed), and Microsoft Foundry. One caution belongs in the entry: all requests to a retired model fail.

On data handling, the Messages API is eligible for zero data retention and for HIPAA readiness. The zero data retention eligibility has an exception worth recording, because restrictions apply to the models that Anthropic designates as Covered Models.